**Questions and answers on the returns fold in the single-agent-loop-kit example run**

On 2026-10-08, the runbook of the Tamberwick Home support desk example in Anthropic's `anthropics/single-agent-loop-kit` repository was run for real, and the returns subagent was folded into the main agent. Tamberwick Home is a made-up retailer.

*Why was returns folded first when the audit's plan ranked something else higher?*
The runbook asks for returns first, on the grounds that it is the smallest change to watch. The plan's default order was different. The audit's verdict for `orders` and `shipping` was a merge, the worklist carries that out as one fold of the pair straight into the main agent, and the plan places it ahead of the returns fold.

*Did the run show that `create_return` refuses a return that the policy forbids?*
It did not, because the eval never tried such a return. The proof of that refusal is the unit test in the diff, `fold-returns.diff`.

*Was the returns skill shown to be worth keeping?*
The records give no evidence either way. A check with and without the skill is the test for that, and it was not finished.

*Can a run on today's eval be compared with this one?*
Yes, if the later tasks are left out. The recorded run was scored on t01 to t12, and the eval has since gained t13 to t19, tagged `break-check`. Adding `--skip-tag break-check` to `compare.py` limits the comparison to the same twelve tasks.